**Needing a cache longer than the default on Claude via Google Cloud**

When the default of 5 minutes is too short for a workload, a 1-hour duration is the other option. Developers can also choose between letting caching happen automatically and placing explicit cache breakpoints, and cache diagnostics are offered alongside both. These choices make up the prompt caching support in Claude Models on Google Cloud (Anthropic managed), the version of the Claude API that Anthropic operates while Google Cloud manages access and billing. They belong to the Messages API and carry no beta label there. Model support appears on the feature's page.